# Will Claude Code ask me? Three scenarios

Permission behavior in Claude Code moved in small ways during the week of December 21, 2026. Try predicting each outcome before reading the answer.

**Scenario 1.** A path is listed in `sandbox.filesystem.ask`, and a sandboxed command tries to open it.

*Answer:* You get a prompt. The setting, added in 2.1.354 (December 21, 2026), holds paths that stay closed to sandboxed commands until you allow them.

**Scenario 2.** On Windows, in auto mode, Claude wants to run this in Git Bash:

```bash
cd out && rm -rf *
```

*Answer:* It depends on the version. The target of this `rm` isn't written out, and such commands used to be met with a question or a refusal. Version 2.1.358 (December 24, 2026) improved auto mode so that it checks the command itself.

**Scenario 3.** You resume an older conversation, switch permission modes, then open `/rewind` and select a prompt from before the resume.

*Answer:* Your current permission mode stays in place, following a change in 2.1.354. The same holds for a prompt that predates a `/branch`.

**Scenario 3, varied.** The prompt you select was a plan mode prompt.

*Answer:* Plan mode turns on. That exception survived the 2.1.354 change.

To learn which of these answers apply to your machine, check the installed version:

```bash
claude --version
```